The Summ connector on the Claude marketplace exposes tools, which are named operations an AI assistant uses on a user's Summ crypto tax account. Eight of the tools in its listing concern transactions and rules:

```
add_manual_transaction
edit_transaction
bulk_edit_transactions
inspect_transaction
get_transaction_merge_plan
get_filter_options
create_rule
list_summ_rules
```

They are part of a list of 24 tools, which also covers account connections, reports and tax settings.